**How an MCP server reaches Claude without calling it directly**

A Model Context Protocol (MCP) server sometimes needs output from a language model like Claude even though it has no direct line to one. The route available to it runs through the MCP client that it is connected to: the server puts in a request, and the client places the model call on the server's behalf. MCP calls this mechanism sampling. Under sampling, the client is the party that talks to Claude, and the server only asks for the call to be made.